**Plugins that begin installing after an app update**

Previously optional plugins can start installing on Claude Desktop on 3P devices when an unpinned `"auto_install"` or `"required"` marketplace entry stops acting as `"available"`. Affected entries are `url` entries and credential-free Git entries on your organization's own server, plus `github` entries with no `ref` for Anthropic's four pin-optional marketplaces. To limit devices to one version, pin with a full commit SHA in `ref` or with `manifestSha256`. To leave the choice with users, change `installationPreference` to `"available"` ahead of the update. The version that introduced this behavior was 19.9903.0.